The `session.status_idle` event in Claude Managed Agents (beta) can arrive before the session's output files are visible in `files.list`. Indexing lags the event by about 1-3 seconds. TypeScript code that lists files right after it should retry once or twice when the list is empty; this version allows two retries.

```typescript
import { setTimeout as sleep } from "node:timers/promises";

const params = { scope_id: session.id, betas: ["managed-agents-2026-04-01"] };
let files = await client.beta.files.list(params);
for (let i = 0; i < 2 && files.data.length === 0; i++) {
  await sleep(1000);
  files = await client.beta.files.list(params);
}
```